**A conversation at the whiteboard: sampling parameters and Claude API version `2026-10-21`**

**Priya:** Our tagline generator calls the Messages API with `temperature` set to 1.0. That's the default, so the upgrade can't hurt it, right?

**Marco:** It can. Under `2026-10-21`, a request that contains `temperature`, `top_p` or `top_k` gets a 400 error even when the value equals the default. The parameter has to go, in Message Batch requests as well.

**Priya:** And once it's deleted?

**Marco:** The request samples with the defaults, `temperature` 1.0 included, the same as a `2023-06-01` request that left the parameters out. Your generator behaves as it does today.

**Priya:** The label extractor worries me more. It runs on Claude Sonnet 4.6 with a lowered `temperature` so the output stays consistent.

**Marco:** That one does change. Claude Sonnet 4.6 accepts non-default values, so dropping the parameter removes the effect you relied on. Claude 4.7 and later models already accept only the defaults, so they sample as before.

**Priya:** Which setting do I use instead?

**Marco:** There isn't one. You either stop sending the parameter, or you keep that request on `2023-06-01`.

**Priya:** Does upgrading the SDK decide the version for me?

**Marco:** Yes. The SDK and `ant` CLI major versions built for `2026-10-21`, such as Python `anthropic` 2.0.0 and CLI 2.0.0, send `anthropic-version: 2026-10-21` on every request, where earlier versions sent `2023-06-01`. Their Amazon Bedrock and Google Cloud clients do too. The three parameters are gone from the SDK types and the CLI flags. On Bedrock, `2026-10-21` is available only for Claude 4.7 and later models, so calls there to a model numbered 4.6 or lower stay on the SDK version they use today.